Two rows for one job and one shift show different quantities, and a busy plant manager says to just add them up or keep the bigger number.

The data-consolidate skill in Claude for Manufacturing rules out doing either automatically. For a duplicate key (Class 8), where a key repeats on a side that should hold it once, the proposed fix reads: "None automatic, ever. Never silently pick one." The skill tells Claude to surface both rows with their full values and let the user say which is real.

Its reasoning is that summing the rows and picking the larger are both wrong, and both are invisible once done. The repeat could be a genuine duplicate, a correction that was appended rather than replaced, or two systems sharing a number space. The manager sees both rows and makes the call.